No alias and no announced end date: that combination describes one deprecated model on the Claude API and the platforms sharing its schedule (Microsoft Foundry, Claude Platform on AWS and Anthropic managed Google Cloud). It is Claude Mythos Preview, called by the full ID `claude-mythos-preview`, and its retirement is marked TBA. The successor is `claude-mythos-5-2`, which is limited to verified organizations; others use `claude-fable-5-2`.